Eight hours was enough to get a complex, regulated benefits calculation working, with 80% of it right on the first pass. Embedding a new regulatory rule, historically a job of 12 to 18 months, now takes days. Both figures describe what DXC Technology achieved using Claude in its insurance business, as reported in the customer case study Anthropic published about DXC.